**Does an Agent Skill's description have to sit on one long line in SKILL.md? Mine is a couple of sentences and it's awkward to read that way.**

It doesn't. The frontmatter is YAML, so you can write `description: >` and put the text on indented lines beneath it using the `>` block syntax. This description for a CSV analysis skill is written that way:

```yaml
description: >
  Analyze CSV and tabular data files — compute summary statistics,
  add derived columns, generate charts, and clean messy data. Use this
  skill when the user has a CSV, TSV, or Excel file and wants to
  explore, transform, or visualize the data, even if they don't
  explicitly mention "CSV" or "analysis."
```

However you lay it out, the description must stay under the 1024-character limit in the Agent Skills specification.